One round trip is enough to open a Claude Managed Agents (beta) session that already has a graded goal. Rather than creating the session and then sending `user.define_outcome` separately, include that same event, under the same rules, at creation time. Two mistakes make the API reject the entire create with a 400: supplying multiple outcome events, or omitting `rubric` from the outcome. The single event goes in the session's `initial_events` array.